"React Native Meeting Embed" is a use-case guide in the partner-built Zoom plugin for Claude, which lives in the GitHub repository anthropics/knowledge-work-plugins. The guide describes the flow to use when Zoom meetings need to run inside a mobile app built with React Native. It lists when the flow applies, which plugin skills to chain, and the typical sequence of steps from token issuance to teardown. Its file path is `partner-built/zoom-plugin/skills/general/use-cases/react-native-meeting-embed.md`.